**Can I work out an organization's active settings from its roles and groups?**

*I was going to infer what's enabled by combining the directory data I already pull from the Compliance API.*

There is a dedicated endpoint for that, so no inference is needed. The directory endpoints tell you about structure: organizations, users, roles, and groups. The effective-settings endpoint of the Compliance API complements them by returning the data-privacy, security, and capability settings actually in force for one organization. It answers for a single organization at a time and uses a Compliance Access Key with the `read:compliance_org_data` scope. When you store the result, note that `organization_id` in this response is a bare UUID, equal to the `uuid` that List organizations returns.